The policy for new workspaces can make customer-owned storage mandatory. Customer-owned storage is the part of Enterprise Frontier Safeguards (EFS, in beta) that keeps a workspace's Sealed Safety Data in a bucket in your own cloud account. An organization using EFS can apply the policy so that every new workspace that keeps Sealed Safety Data is required to use such storage.